**Q: I'm checking what the SpotDraft plugin lets Claude fetch about a contract. Which tool names should I be looking at?**

The SpotDraft plugin in the Claude marketplace lists these eleven tools for retrieving contract information:

- `get_contract_list`
- `get_contract_details`
- `get_contract_content`
- `get_contract_status`
- `get_contract_types`
- `get_contract_versions`
- `get_contract_activity_log`
- `get_contract_approvals`
- `get_contract_download_link`
- `get_contract_key_pointers`
- `get_related_contracts`

Ten of the eleven share the prefix `get_contract_`, and `get_related_contracts` is the one that doesn't. They are part of the plugin's 24 listed tools. The marketplace listing describes this ability in words as well, saying that Claude can pull up contract details, metadata and version history and can search and filter across your entire contract repository.